The `cold-start-interview` skill of the ai-governance-legal plugin, in Anthropic's claude-for-legal repository, caps each turn at 2-3 questions and defines those as answerable prompts, with subparts counted. One question that has 5 subparts is therefore 5 questions. The test it gives Claude is whether the user can answer without scrolling: questions that do not fit on one screen are too many. Where possible, it prefers structured tap-through questions.